Darius leads a small web team and wants to write down, for Claude Code, what the app is built with, how to run it and how code should look. He has a blank file open and no idea how to lay it out.

The file he needs is CLAUDE.md, a Markdown file in the project root that Claude Code reads at the start of each session. A typical one has three short sections, covering the project, its commands and its code style:

```markdown
# Project

This is a Next.js 15 app using the App Router, Tailwind, and Drizzle ORM.

# Commands
- Dev server: `pnpm dev`
- Run tests: `pnpm test`
- Lint: `pnpm lint`

# Code Style
- Use 2-space indentation
- Prefer named exports
- All API routes go in app/api/
- Use server actions instead of API routes where possible
```

Darius keeps the headings and substitutes his team's own stack, commands and rules.